A team that wants Claude usage billed through Google Cloud Marketplace, and wants to authenticate with Google Cloud IAM credentials, does not have to give up any part of the Anthropic API. Claude Models on Google Cloud (Anthropic managed) serves Messages and Models along with Batches, Files, Admin and all beta surfaces by way of Google Cloud. In Python, the Anthropic SDK class built for this route is `AnthropicGoogleCloud`.